`shared.reflect_prompt` stores the reflective prompt that closes every student worksheet in a science lesson from Anthropic's `k12-lesson-differentiation` skill. The prompt reads "What are you still wondering about?" and is present on all three tiers: below, at and above. Claude must also name it in each tier's Worksheet tasks line in the lesson plan, because a printed task that the plan never mentions counts as a failure.